**The message list in an MCP sampling request**

The list of messages in a Model Context Protocol (MCP) `sampling/createMessage` request holds the conversation that a server wants the client's LLM to complete. That list SHOULD NOT be retained between separate requests. The wording is SHOULD NOT, which makes it a recommendation and not an absolute prohibition. Sampling itself has been deprecated since protocol version `2026-07-28`, and existing implementations SHOULD migrate to integrating directly with LLM provider APIs.